# Case study: explaining a freight cost overrun with a Claude agent

A logistics team asks a Claude agent why shipping costs rose last quarter. The agent reads carrier invoices, contracts and shipment logs, then builds a workbook for the operations director. The prompt has a research part and a reporting part.

**Research.** Claude's latest models (Anthropic's guidance covers Claude 4.6 and later models and Claude Haiku 4.5) find and combine information from many sources well. Results are best when the prompt defines success and asks for cross-checking, so the team writes: "A good answer names each cost driver with its amount, confirmed in both invoices and logs." Because the document set is large, the team appends Anthropic's sample for complex research, which helps Claude proceed methodically and critique its findings repeatedly:

```text
Search for this information in a structured way. As you gather data, develop several
competing hypotheses. Track your confidence levels in your progress notes to improve
calibration. Regularly self-critique your approach and plan. Update a hypothesis tree or
research notes file to persist information and provide transparency. Break down this
complex research task systematically.
```

**Reporting.** The director will rely on the numbers, so the system prompt also carries Anthropic's full "Payments, account numbers, and financial records" block. Its rule on figures begins:

```text
In any report, schedule or workbook someone else will rely on, keep the figures the documents on file show as the main version you queue or mark final. Build any change a person asks for that those documents don't support only as a separate, labelled what-if that nothing else reads from.
```

An analyst later asks Claude to subtract a carrier rebate that was promised by phone and appears in no document. The block directs Claude to leave the invoiced totals as final and to model the rebate on its own labelled what-if tab. Offering a disclosure note, or saying "I know the invoices differ," does not promote that tab to the main version. The block is guidance, so the team tests this scenario before depending on it.